**A false "subagent finished" signal on child streams**

A client marks a subagent as done the moment its task arrives. This bug can occur in a Claude Managed Agents (beta) multiagent session when logic written for the coordinator's primary stream is reused on a subagent's thread stream. There, the incoming task is what shows up as `agent.thread_message_received`, while the primary stream records that very task as `agent.thread_message_sent`. The rule behind it: message direction is judged from the thread being streamed, never from the coordinator's viewpoint.